After a release, a backend developer finds four issue reports posted in a single Slack channel thread. They touch different parts of the code, and he wants a separate draft pull request for each one. He isn't sure how to phrase the request so the fixes stay apart.

With Claude Tag in Slack, he can paste this into the thread that holds the issues:

```text
@Claude for each of these issues, start a new thread in this channel and fix it there. Open a draft PR in each, and post the links here when the threads are up.
```

The wording states one thread per issue, names a draft PR as the deliverable in each, and asks for the links back in the original thread. Each new thread runs its own session in its own sandbox, so the four fixes proceed at the same time. The pattern is meant for tasks that are independent of each other.